**My MCP server wraps an API that another company runs. Do I have to disclose that when I submit it as a Claude connector?**

Yes, the Connectors Directory developer portal asks about it in the Data handling step. You state which of three cases describes the underlying API: it's your own, it's proxied from a partner with permission, or it belongs to a third party you don't control. If the other company is a partner that has given permission, the second case fits. If it's an outside API you don't control, the third does.

The step also asks whether the connector handles personal health data or sponsored content.